**Provisioning a credential under Centralized Management**

When a parent organization is enrolled in Centralized Management, admin.claude.com is a place to create the credential for the Claude Compliance API's directory and settings endpoints. Otherwise it is created in claude.ai. Each cURL request then includes two headers:

```bash
-H "x-api-key: $ANTHROPIC_COMPLIANCE_ACCESS_KEY" \
-H "anthropic-version: 2026-10-21"
```

The value in the first header has to be a Compliance Access Key (`sk-ant-api01-...`), the only kind these endpoints accept.